To ask Claude Opus 5.6 a single question from C#, a developer names the model, sets a token limit and supplies one user message. In the Anthropic C# SDK the question is wrapped in a `UserMessageParam`, and the three values are collected in a `MessageCreateParams`, both imported from `Anthropic.Models.Messages`. The finished object is then passed to the non-beta method `client.Messages.Create`, where `client` is an `AnthropicClient`.

```csharp
using Anthropic.Models.Messages;

var parameters = new MessageCreateParams
{
    Model = "claude-opus-5-6",
    MaxTokens = 16000,
    Messages = [new UserMessageParam { Content = "What is the capital of France?" }]
};
var response = await client.Messages.Create(parameters);
```